`PROBE_JS_URL` and `PROBE_WASM_URL` are optional `.env` keys described in the probe-sdk skill reference of the partner-built Zoom plugin for Claude. The first overrides the URL for the runtime JS of Zoom's Probe SDK, and the second overrides the URL for the probe runtime WASM loader. Each value points to a file hosted by the developer's app or infrastructure. Left empty, the keys fall back to the defaults:

```
PROBE_JS_URL=
PROBE_WASM_URL=
```